**Q: Could someone give me a complete curl command for making a new Claude Workspace on Google Cloud, Anthropic managed? I only need a name, a color and some tags.**

This calls the Claude API's Create Workspace endpoint (beta) with those three fields:

```bash
curl https://claude.googleapis.com/v1/projects/$ANTHROPIC_GOOGLE_CLOUD_PROJECT/locations/global/claudeOrganization/invoke/v1/organizations/workspaces \
    -H 'Content-Type: application/json' \
    -H 'anthropic-version: 2026-10-21' \
    -H "Authorization: Bearer $(gcloud auth application-default print-access-token)" \
    -d '{"name": "Workspace Name", "display_color": "#6C5BB9", "tags": {"env": "prod", "team": "platform"}}'
```

Before running it, set `ANTHROPIC_GOOGLE_CLOUD_PROJECT` to your Google Cloud project. The `gcloud auth application-default print-access-token` call supplies the access token for the `Authorization` header. Replace `name` with a string of 1 to 255 characters. The optional `display_color` is the hex code that represents the Workspace in the Anthropic Console, written as `#` followed by six hexadecimal digits.